**Q: Plugin hooks on remote SSH machines with Claude Desktop 3P: manageable by admins or not?**

They are manageable. Administrators can control plugin hooks on the host for SSH remote sessions in Claude Desktop on third-party (3P), the Code sessions whose Claude Code engine runs on a machine reached over SSH. One reason to look at this is the account involved. Hooks that run on the host run as the SSH user, just as commands and local MCP servers do, and they may be able to use credentials that are already on the host. Examples include an AWS profile, an Azure CLI sign-in, or Google application default credentials. SSH remote sessions on 3P are available in Claude Desktop 1.40609.0 or later.